Twice now, the developer of a ferry-timetable agent has rerun a notes cleanup with the guidance "change the sentence about pier 4 to say pier 6," and both times the sentence came back as it was.

This is expected with Dreams in Claude Managed Agents, a research preview feature on the Claude API. A dream reads a memory store (the agent's saved notes) and past session transcripts, then writes a separate output store. Its pipeline is a synthesis pass over those inputs, not an editor applied to the store's text. Imperative `instructions` that target particular lines, like "change sentence X to Y" or "fix the count in section Z," generally produce no change.

For the pier number, the developer edits that individual memory with the Memory Stores API, directly on the output store. The `instructions` field remains the place for broad guidance such as focus areas or output conventions.